Sending custom audio into a Zoom meeting from Windows calls for a virtual microphone class. It stores the `IZoomSDKAudioRawDataSender` passed to `onMicInitialize(IZoomSDKAudioRawDataSender* pSender)` and also overrides `onMicStartSend`, `onMicStopSend` and `onMicUninitialized`. In the Zoom plugin from anthropics/knowledge-work-plugins, the class is called `ZoomSDKVirtualAudioMic`, and the Zoom Meeting SDK interface it derives from is `IZoomSDKVirtualAudioMicEvent`.

```cpp
#include <rawdata/rawdata_audio_helper_interface.h>

class ZoomSDKVirtualAudioMic : public IZoomSDKVirtualAudioMicEvent {
    // onMicInitialize, onMicStartSend, onMicStopSend, onMicUninitialized
};
```